Summaries follow shorter clocks than other files in a customer-owned Amazon S3 bucket for Enterprise Frontier Safeguards (EFS), which is in beta. `ReviewExpiryDays` (`review_expiry_days` in Terraform) sets the days until Safety Case files and your team's responses expire, but a summary expires after 28 days whenever that is sooner. After it expires, is replaced, or is deleted, a summary stays as an earlier version for no more than 3 days.